**I thought list methods in the Anthropic .NET SDK returned an async stream. Wrong?**

For `client.Models.List()`, yes, that belief is mistaken, and it leads to a common compile error in C# code for the Claude API. The method returns `Task<ModelListPage>`: a task that completes with one page of results. A `Task<...Page>` is not async-enumerable, so the compiler rejects `await foreach` on it.

```csharp
// Does not compile: List() returns Task<ModelListPage>
// await foreach (var m in client.Models.List()) { }

// Compiles: turn the task into a page first
var page = await client.Models.List();
foreach (var m in page.Items)
{
    Console.WriteLine(m);
}
```

Once you hold the page, iteration works. `page.Items` covers that one page, and `await foreach (var m in page.Paginate())` covers all of them.